**Q: I'm checking my chart folder before assembling an initiating-coverage report. Which files does the Company 101 part use, and at what size?**

Task 5 of the initiating-coverage skill (Anthropic's financial-services repository) names ten PNG files from the `task4_charts/` folder for Company 101, the background pages 6-17:

```
chart_05_company_overview.png
chart_06_company_timeline.png
chart_07_org_structure.png
chart_08_product_portfolio.png
chart_09_customer_segments.png
chart_10_market_size_evolution.png
chart_11_industry_trends.png
chart_15_TAM_sizing.png
chart_16_competitive_positioning.png
chart_17_market_share.png
```

Eight of them are inserted at 6 inches wide. The two exceptions are `chart_07_org_structure.png`, under Management Team, and `chart_17_market_share.png`, under Competitive Landscape, which are both 5 inches wide. The charts are produced in Task 4 of the skill.